A platform engineer at a publishing house, Dmitri, is building an internal admin tool. One button should let staff start asking again for a connector that the company had closed to requests. Before writing any code, he has to tell the security lead what kind of key the tool will hold.

The button will call the Claude API's Delete Connector Request Block endpoint, `DELETE /v1/organizations/connector_request_blocks/{directory_connector_id}`, which removes the organization's block on requests for one directory connector. The credential it accepts is an Admin API key with the `write:connector_requests` scope. Dmitri's tool sends that key as a bearer token, alongside the required beta header:

```
Authorization: Bearer $ANTHROPIC_API_KEY
anthropic-beta: ce-connectors-2026-09-16
```

The endpoint is part of the Connectors API, which is in beta and available only to Claude Enterprise organizations, excluding those with HIPAA readiness enabled.